Five business days is the staleness limit that `customer-inquiry-intake` and `rfq-to-quote` apply to an RFQ when the plant has set none, marked "default, not plant-set". Other gaps are handled in a similar way: a plant with no sites defined is read as single-site, with a question before any site-scoped value is applied; absent vocabulary brings canonical names identified as such; absent templates bring a neutral layout flagged as not the controlled format; and an unset report depth gives full detail in `ncr-writeup` and `root-cause-capa`. These defaults belong to the Claude for Manufacturing degradation map.